A special education teacher previews a math handout and asks why only one problem has help with wording and why some answer spaces are lined.

The `k12-lesson-plan-creation` skill, in Anthropic's k12-teacher-skills repository, builds the math student page (the `id: "student_materials"` document) from a skeleton that Claude adapts. A warm-up carries the anchor task, a practice section pairs each problem with an `answer_box`, and a `page_break` precedes the exit ticket. The first and last sections read:

```
"<warm-up heading, kid-facing>"  group[ from_shared:anchor_task, answer_box ]
"<exit heading, kid-facing>"     group[ from_shared:exit_ticket, answer_box ]
```

A bare `answer_box` sizes to the grade band, and `ruled: true` is used when the answer is composed sentences. A sentence support, plain text before the `answer_box`, goes only on the one problem whose hard part is the writing move.